rill-metrics-view is the skill in the Rill plugin, a Claude marketplace listing for the Rill business intelligence platform, that handles metrics views. A metrics view is one of Rill's resource types and belongs to the semantic layer. The skill covers these views together with their dimensions, measures and security policies, and it is one of eight skills the plugin includes.